**What does Spellbook actually do, and who uses it?**

Spellbook is a legal AI company whose Claude-powered agents draft and review contracts inside Microsoft Word and compare their terms against the market. Much of the work starts early: by the time a lawyer opens a contract, Spellbook's AI has often already pulled it in from email, Slack, or Salesforce, flagged the risks, and drafted the redlines (the marked-up proposed edits). According to Anthropic's case study on Spellbook, the company launched in 2022 and has since grown to 5,000 customers across 80 countries. Those customers range from law firms to in-house legal teams at companies like LG, Dropbox, and eBay.